**Clever idea or bad idea: detect a slow replier, then upgrade that Claude conversation's prompt cache to the 1-hour lifetime on the fly?**

The upgrade carries a charge. When Anthropic tested it, the first turn added at 1 hour to a conversation already cached at 5 minutes wrote the entire prompt again. With 100,000 tokens on Claude Opus 5.5, that turn cost $0.80 USD, while a turn that simply read the cache cost $0.02 USD of input.

The re-write happened once, not on each later turn. Decide the duration up front, when the conversation starts, using the gaps between requests that you see in your traffic.